**I assumed the shopping agent in anthropics/commerce-agents offers two or three alternatives for every step of a plan. Does it?**

No. The default in its `planning-goals` skill, which handles plans made of several purchases toward a goal like an event, a trip or a project, is one pick per step. Claude is told to add a second option only where the choice costs the customer something either way. The skill's example is price against durability, where the customer gives up something whichever item they take. A step without that kind of trade-off carries a single item.